A restaurant shift-scheduling vendor serves customers through Claude Platform on AWS, Claude Models on Google Cloud (Anthropic managed) and Amazon Bedrock (bedrock-runtime). Swapping two shifts is easy, while building a holiday roster takes real reasoning. An engineer is tired of maintaining three model lists and wants one.

Adaptive thinking handles that mix, because Claude determines for each request whether to think and for how long. All three platforms support it on these 14 models:

* Claude Haiku 5.5
* Claude Sonnet 4.6, 5, 5.5 and 5.6
* Claude Opus 4.6, 4.7, 4.8, 5, 5.5 and 5.6
* Claude Fable 5, 5.1 and 5.2

In the Messages API, the request sets `thinking` to `{"type": "adaptive"}`. The API matters too: bedrock-runtime lists only the Messages API, whereas the other two platforms also list Managed Agents. A design shared by all three should therefore rest on the Messages API.